**Q: After my worker finishes a Claude Managed Agents session in a self-hosted sandbox, does the transcript vanish by itself?**

It does not. A Managed Agents session is a stateful resource, and its transcript persists until you delete it. Running the tools on your own host leaves that unchanged, so removing a transcript is an action you take.

The zero data retention (ZDR) status matches this: Managed Agents with self-hosted sandboxes (beta) is not eligible for ZDR. One exception exists, for self-hosted Managed Agents under Legacy ZDR. Watch the similar names. A self-hosted sandbox moves only tool execution to your infrastructure while Anthropic keeps running the agent, whereas self-hosted Claude Managed Agents means operating the entire service yourself.